**Where's the org switcher in Anthropic's Verification Portal? We resell Claude with EFS, and I want to flip over to our internal org for a minute.**

The current organization's name sits at the bottom of the portal's sidebar, and clicking it lets you select another. In your case, hold off. A company that offers Enterprise Frontier Safeguards (EFS) to its customers must not switch to its internal organization in the portal, and must not open the portal from that organization, until the internal organization is linked to the one that serves customers. Either action can block that link. Once the two organizations are linked, the restriction no longer applies.